A coffee roaster's only developer has three ideas and wonders which of them need customers to approve anything. The first is a nightly job that writes tasting notes with Claude under the roaster's own credentials. The second lets subscribers who already use Claude join a brewing app with no new password. The third lets café chains pay for the Claude usage in an ordering assistant themselves.

The nightly job needs no OAuth app, because a product that calls Claude with its own organization's credentials doesn't require one. The other two ideas fit Claude Platform OAuth: Signing in with Claude handles the password-free signup, and Linked billing lets each chain pay through its own Claude organization, provided that organization pays Anthropic directly. Claude Platform OAuth is in beta and might not be suitable for production use.